After borrowing a colleague's shell setup, the developer of an aquarium-care advice tool finds that the `ant` CLI no longer signs in with the active profile, the saved configuration it uses by default. The borrowed file sets a single Google Cloud value, a location.

One value is enough. The CLI has three settings for Claude Models on Google Cloud (Anthropic managed): the project, the workspace ID and the location. They come from `--google-cloud-*` flags or `ANTHROPIC_GOOGLE_CLOUD_*` variables, and `ant` uses them when any one is set, getting its credential from Google Application Default Credentials.

These settings outrank the active profile. They rank below the Workload Identity Federation environment variables, which exchange an identity provider's JWT for a short-lived Anthropic token. To return to the profile, the developer lists the stray variables and unsets them:

```bash
env | grep ANTHROPIC_GOOGLE_CLOUD_
```